A developer is writing a command-line surf report tool in Go and wants Claude to call a weather function as often as needed, with a cap on rounds and a clear signal when the exchange has ended.

The Go SDK's tool runner (beta) handles this loop by running tools and maintaining the conversation. `client.Beta.Messages.NewToolRunner` takes a slice of `anthropic.BetaTool` values and an `anthropic.BetaToolRunnerParams` struct. That struct holds the request in `BetaMessageNewParams` and the cap in `MaxIterations`. A `for` loop steps the runner with `NextMessage(ctx)`, and a `nil` message means the conversation is complete. Below, `getWeather` is a tool defined earlier.

```go
runner := client.Beta.Messages.NewToolRunner(
	[]anthropic.BetaTool{getWeather},
	anthropic.BetaToolRunnerParams{
		BetaMessageNewParams: anthropic.BetaMessageNewParams{
			Model:     anthropic.ModelClaudeOpus5_6,
			MaxTokens: 1024,
			Messages: []anthropic.BetaMessageParam{
				anthropic.NewBetaUserMessage(anthropic.NewBetaTextBlock(
					"What's the weather in San Francisco?",
				)),
			},
		},
		MaxIterations: 10,
	},
)

for {
	message, err := runner.NextMessage(ctx)
	if err != nil {
		log.Fatal(err)
	}
	if message == nil {
		break // conversation complete
	}
}
```